**Q: I copied a Java snippet for Claude from a February 2025 blog post, and the imports don't resolve against a newer Anthropic SDK. Why?**

A likely cause is version 0.8.0 of the Anthropic Java SDK, released on 2025-03-13. It made a breaking change that moved classes into subpackages and shortened their names. A snippet from February 2025 was written against 0.5.0 or older, so both its import paths and its class names can be out of date. Look up each class in the version you have installed and update the import and the name together. A later release may matter too: version 2.0.0 (2025-05-22) was also breaking and improved some class names.